# Briefing: How Edits Are Made and Checked in deck-refresh

**Subject.** Phase 4 (execute, preserve and report) of the deck-refresh skill, which Anthropic publishes in the pitch-agent plugin of its anthropics/financial-services repository for updating the numbers in an existing deck.

**Two mechanisms.** The skill runs in the PowerPoint add-in and in chat, and Claude is told to identify which one applies before starting. With the add-in, the specific run, cell or chart series is edited in the live deck. With chat, where the deck is an uploaded file, each affected slide is regenerated with the new value, all other elements are kept exactly as they were, and the slide is written back to the file.

**One standard.** Each change is to be the smallest edit that does the job.

- Text in a shape receives the new value and keeps its font, size, color and bold state.
- In a table, only the cell changes.
- In a chart, the underlying series values are updated so that the bars or lines move. A new label over old data makes the chart lie.

Anything that did not need touching is not reformatted, since the deck is what defines the formatting.

**Closing report.** After the last edit Claude reports what actually happened. The skill's sample reads:

```
Updated 11 values across 8 slides.

Changed:
  [the list from Phase 3, now past-tense]

Still flagged — did NOT change:
  Slide 3 — "+15% YoY" (derived; confirm separately)
  Slide 7 — "12% market share"
```

**Visual check.** Every edited slide is to be verified visually. A figure that grew longer, such as `$485M` becoming `$1,205M`, may overflow its text box or push a table column's width.